After a Claude Managed Agent is closed out, the founder should know where to find it, how to rebuild it and how to check on it again. The Console answers the first point: platform.claude.com → Managed Agents, within the workspace of the API key. `LAUNCH.md` answers the second, letting the folder recreate the agent anywhere. Running `/wrap-up` again answers the third. Claude fits all of this into the one short closing line required by the `wrap-up` skill in the GitHub repository anthropics/launch-your-agent.